**I'm writing a client for the whole Compliance API. Can I use `after_id` everywhere, including users, groups, and files?**

No. Many endpoint families use page tokens: the response returns `next_page`, and you send that value back as `page`. This covers organizations, projects, project attachments, users, roles, role permissions, groups, and group members, where the sort order depends on the endpoint.

Local and remote sessions and their session messages also use `page` and `next_page`. Sessions come newest first, and messages come oldest first by default.

Files have no pagination at all, because each is retrieved individually by ID. The `after_id` and `before_id` cursors belong to activities, chats, and chat messages.